After a brainstorm, a nonprofit coordinator has a shared board crowded with fundraising gala ideas in no useful order. She has started dragging items around by hand, and she suspects something is missing between booking the venue and sending invitations.

In Claude Whiteboards, which is in beta on Pro, Max, Ultra, Team, and Enterprise plans, she can hand both jobs to Claude. To reorganize, she asks Claude to regroup the board by theme or to turn it into a timeline. A timeline suits a gala, since the tasks lead up to a date.

To find gaps, she asks what's missing between two steps, here the venue booking and the invitations. Claude adds its suggestions directly to the board for her to check, so she reviews each one against what she knows about the event.